**Work log: one platform engineer's afternoon of Claude connectivity tickets**

**13:05.** First ticket concerns the batch service that calls `api.anthropic.com` through our gateway. That host's certificate is changing to a P-384 key, and nobody has verified that we can complete such a handshake.

**13:20.** Pointed the batch service's own HTTP client at `https://code.claude.com/docs`, a host that uses P-384. Left the gateway route and TLS settings exactly as they are for Claude traffic, since the check is meant to exercise that same path.

**13:22.** Handshake failed: `wrong curve`.

**13:40.** Two fixes exist. One is enabling the curve itself, `secp384r1`. The other is enabling TLS 1.3, which is the recommended option and will eventually be mandatory for the Claude API. Went with TLS 1.3 and applied it to the gateway's outgoing connections.

**13:55.** A colleague proposed pruning older TLS versions and curves in the same change. Declined, because disabling what is currently enabled can break connections.

**14:10.** Repeated the request through the gateway. Handshake succeeded. Ticket closed.

**14:30.** Second ticket, different product: Claude Platform on AWS. In the new staging account, every request returns:

```text
"Outbound web identity federation is disabled for your account"
```

**14:45.** Ran this in the staging account:

```bash
aws iam enable-outbound-web-identity-federation
```

**14:50.** Requests now go through. The command is needed once per AWS account, so having run it in production months ago did nothing for staging. Added a line about this error and command to our account setup notes.